`SELF_HOSTED_AGENT_PROXY_CA_FILE` and `SELF_HOSTED_AGENT_PROXY_KEY_FILE` are two of the environment variables that Claude Code's self-hosted Agent Proxy reads when it starts. The first is required and holds the path of the PEM file for the interception certificate authority (CA). The second holds the path of the Agent Proxy key file. The `run` command (`claude self-hosted-agent-proxy run`) gives it the default `/etc/agent-proxy/agent-proxy-key`.

```bash
export SELF_HOSTED_AGENT_PROXY_CA_FILE=/path/to/ca.pem
export SELF_HOSTED_AGENT_PROXY_KEY_FILE=/etc/agent-proxy/agent-proxy-key
```